**Separate output code for replies and permission prompts?**

*Claude Code channel with permission relay. Do I need two delivery mechanisms?*

One is enough. Claude Code's TypeScript `webhook.ts` example channel has two outbound handlers: the `reply` tool handler, which Claude calls, and the permission request notification handler, which Claude Code calls when an approval dialog opens. Each passes its text to the same `send()` function, which broadcasts to every listener on the `/events` SSE stream:

```ts
const listeners = new Set<(chunk: string) => void>()
function send(text: string) {
  const chunk = text.split('\n').map(l => `data: ${l}\n`).join('') + '\n'
  for (const emit of listeners) emit(chunk)
}
```

A real chat bridge would POST to its platform instead of writing to that stream. Note that channels are in research preview, with explicit enablement required for Team and Enterprise organizations.